`display: "summarized"` in the Claude API `thinking` parameter requests a summary of Claude's thinking, yet it does not promise that one will exist. The thinking block, which holds that summary, is optional. Claude can skip thinking, and the stream then begins with text. Code that streams thinking summaries should therefore react to each block's type as it starts, without assuming that the first block is a thinking block.